**Claude Code's /diff panel compared with switching windows or running git diff**

A developer working with Claude Code may want to see what has changed in the code before committing it. Anthropic's changelog names two ways of checking that its diff panel lets a user skip: switching windows and running `git diff`, the Git command that prints differences in files. The table sets these beside the panel.

| Approach | What the user does |
|---|---|
| Switching windows | Moves to another window to look at the changes |
| `git diff` | Runs the Git command to see the changes |
| `/diff` panel | Toggles `/diff` in fullscreen mode, which opens a panel beside the conversation |

The panel's content is the user's uncommitted changes, meaning edits not yet recorded in a commit, and it shows them as Claude edits. Anthropic states the benefit this way: "You can review what Claude is doing while it does it and catch a wrong turn early, without switching windows or running git diff." The claim concerns both timing and place. The review happens while Claude is working, and it happens next to the conversation.

One condition applies: Anthropic describes toggling `/diff` to open the panel in fullscreen mode. The changelog files the feature under the CLI surface, that is, Claude Code's command-line interface, and it gives Engineering as the department.